Forcing a tool call was not an option on Claude Opus 5.5 at its September 22, 2026 release. A request to `claude-opus-5-5` that asked for the `any` type or the `tool` type got a 400 error back, matching how Claude Fable 5.1 treats those two types. Requests written that way need to switch to `auto` and use strict tool use. The request parameter that holds these types is `tool_choice`.